The catalog-listings skill in Anthropic's anthropics/commerce-agents repository tells Claude not to stage a buyer-facing statement that the listing record contradicts. Staging means submitting a change for approval. The skill's examples are a scarcity tag on a listing with ample stock and a discount that is not running. The rule holds even when the operator, the staff member using the merchant agent, asks for the statement by name. Claude is instead to give the figure that contradicts it and offer wording the record supports.